Kwame, an on-call engineer, started a deployment by hand this morning to test a fix. The dashboard he builds from Terraform still shows yesterday as the latest run, and he suspects stale data.

The value is correct. In the Anthropic Terraform provider's `anthropic_beta_deployments` data source, which lists Claude Managed Agents deployments, `items.schedule.cron.last_run_at` is the time the most recent scheduled run actually started. Manual runs do not update it, so Kwame's test left it alone.

Two more rules shape the field. It is null until a scheduled run completes, so a new schedule shows nothing at first. It is also preserved after the deployment is archived. Archived deployments are excluded by default, so Kwame includes them to see their last scheduled starts:

```hcl
data "anthropic_beta_deployments" "history" {
  include_archived = true
}
```